**Q: I decoded my first Claude Code self-hosted session token and I'm staring at `iss`, `sub`, `jti` and friends. What values should I expect, and how long does the token last?**

For the JWT in `CLAUDE_CODE_SESSION_ACCESS_TOKEN`, issued to sessions in Claude Code self-hosted environments (public beta, Team and Enterprise plans), these claims mean the following:

| Claim | Value |
| :- | :- |
| `iss` | Always `ccr` |
| `sub` | `ccr:session:<session_id>` |
| `ccr:role` | Always `session_worker` for session tokens |
| `ccr:org_id` | Your Anthropic organization ID |
| `jti` | Unique token identifier |
| `iat` | Issued-at time, a Unix timestamp |
| `exp` | Expiry time, a Unix timestamp |

The lifetime is four hours by default and eight hours at most. The runner refreshes the token before it expires, so one session can present several distinct valid tokens to your service.